**Reply to an internal request for Claude usage data**

Hi Tomas,

You asked whether our Claude Compliance API key can pull all of your team's Claude conversations for the tooling survey. It can pull some of them, and the limits are below.

The content endpoints, which return chats, files, projects, project attachments, and local and remote session transcripts, serve Claude Enterprise data only. The Activity Feed covers the whole organization, but what it surfaces is administrative and resource events.

**Your batch service.** It calls the Claude API with an API key, so its prompts and responses are outside the Compliance API. The same holds for whatever your developers typed into Claude Console. The only exception is a flagged message, which comes from the Safety Cases API.

**Claude Code.** Ask each developer how they run it, because three setups are left out:

1. Authentication with a Claude Console Developer API key.
2. Usage routed through a cloud platform, whichever one it is.
3. Claude Code cloud sessions, which execute on cloud infrastructure instead of the developer's machine. The remote session endpoints do return such a session in one case: when it belongs to a project in the new projects experience.

**Local sessions.** These are sessions on users' machines. Any local session under zero data retention is unavailable. For the rest, expect only what was sent to Anthropic. A file that sat in a repository and that Claude never read is on-device activity, and the Compliance API has no record of it.

Send me the list of setups and I will mark which ones we can retrieve.

Ines